**Q: I set `enableFileCheckpointing: true` in my TypeScript Agent SDK app, so I assume checkpointing is also on when I call `claude -p` myself from a terminal. Right?**

That assumption doesn't hold. The Claude Agent SDK enables file checkpointing for you in the sessions it runs with that option (`enable_file_checkpointing=True` in Python). Running the Claude Code CLI directly with `claude -p` is a separate case: there you must set the `CLAUDE_CODE_ENABLE_SDK_FILE_CHECKPOINTING` environment variable yourself. To rewind files to a checkpoint, meaning the UUID of a prompt that started a turn, put the variable ahead of the command:

```bash
CLAUDE_CODE_ENABLE_SDK_FILE_CHECKPOINTING=true claude -p --resume <session-id> --rewind-files <checkpoint-uuid>
```